An agent in a Claude Managed Agents session getting an error result back from its `web_fetch` calls, and a Messages API request with the web fetch tool failing with a 400 error, could share one cause from October 20, 2026: an organization admin had turned web fetch off. That switch was on the Claude Console's Capabilities page, where admins who kept web fetch on could also define allowed or blocked domains for it.